**Authentication failures when testing a Claude Code gateway**

A wrong or expired provider credential, the one configured on an LLM gateway for forwarding Claude Code requests upstream, shows up in the minimal `/v1/messages` test as a `401` from the provider. A problem with the key in your own test request looks different. The key itself may be bad, or you may have sent it as `Authorization: Bearer` to a gateway that reads `x-api-key`, in which case move it to that header. These are the checks for a `401` from the gateway.